A founder of a small candle business has a name picked out and wants to order labels tomorrow. She has no legal training and asks Claude whether the name looks safe to use.

In the ip-legal plugin of Anthropic's claude-for-legal repository, the `clearance` skill (`/ip-legal:clearance`) runs a first-pass trademark triage, and it has a non-lawyer gate for this case. Before issuing output, Claude is told to read the `## Who's using this` section. If the Role is Non-lawyer, Claude warns that the output "is a research triage, not legal advice." Adopting, filing or investing in the mark on the triage alone has legal consequences, including being sued for infringement over a mark that "passed" the check. The warning closes by saying that a registered trademark attorney needs to evaluate before the user moves.